Priya maintains internal tooling for a meal-kit company. Her setup script reuses the key from the recipe-generation service to create a staging area, and the call doesn't work.

That key is limited to one workspace, and the workspace endpoints of the Claude Platform Admin API don't work with keys scoped to a single workspace, workspace keys included. A workspace is a subdivision of an organization that holds its own keys and resources. Priya can switch to any of these credentials:

* A Console Admin API key.
* An access token that carries the `org:admin` scope.
* A personal key or service account key whose scope is the organization.

With the third option, the key has the permissions of the user or service account it belongs to, so she should check what that identity is allowed to do before running the script.